**Todoist plugin for Claude: which tools are for tasks?**

Five of the tools on the Todoist plugin's Claude marketplace listing are named for tasks: `add-tasks`, `complete-tasks`, `find-tasks`, `find-tasks-by-date` and `find-completed-tasks`. Three of them are lookups, since `find-tasks`, `find-tasks-by-date` and `find-completed-tasks` all begin with "find." The other two, `add-tasks` and `complete-tasks`, are named for adding and completing tasks. These five sit within a list of 24 tools for the Todoist plugin, which also has tools for projects, sections and comments.